Everything at Yusuf's company reaches servers as an internal package, and the build pipeline strips binaries to shrink them. After he packaged the two programs for Claude Desktop SSH remote sessions, the checksums on the Linux host no longer matched the ones he had kept from the download.

Preinstalled copies of Claude Desktop's remote server and Claude Code in `/usr/libexec/claude-desktop-ssh` must stay exactly as they were downloaded. Yusuf turns off any packaging step that strips or rewrites programs.

For the altered files already on the host, he runs neither one. As root, he deletes them and installs the original `server` and `claude` files again. Then he signs in as an SSH user and repeats the check of owners, modes and `sha256sum` output. The two checksums must equal those that `sha256sum server claude` printed on the machine where he downloaded the files.